**`PUT /rest/api/3/issue/{keyOrId}/assignee`**

`PUT /rest/api/3/issue/{keyOrId}/assignee` sets the assignee of a Jira Cloud issue. The `jira-api` skill of the Jira plugin in Anthropic's anthropics/claude-tag-plugins repository gives three bodies, all built on `accountId`, Jira Cloud's user identifier:

```
{"accountId":"..."}    # assign this user
{"accountId":null}     # unassign
{"accountId":"-1"}     # auto
```

An actual account ID assigns that person, `null` clears the assignment, and the string `"-1"` assigns automatically.